# Decision guide: when to spell things out for Claude Opus 4.8

Claude Opus 4.8 takes a prompt at its word, most of all at lower settings of the effort parameter, which trades capability for faster speed and lower costs. An instruction given for one item is not silently extended to others, and a request you never made is not inferred. The cases below show where that works in your favor and where the prompt needs another sentence.

**You run structured extraction or a pipeline that must be predictable.**
Literalism is an advantage here. It brings precision and less thrash, and Claude Opus 4.8 generally performs better for API use cases with carefully tuned prompts, structured extraction, and pipelines where you want predictable behavior.

**You show a rule once and expect it everywhere.**
State the scope. A prompt that demonstrates a format on the opening section should also say:

```text
Apply this formatting to every section, not just the first one
```

**Your harness offers subagents and you expect parallel work.**
Subagents are helper agents that the main model launches for part of a task. Claude Opus 4.8 tends to spawn fewer by default, and it responds to explicit guidance on when they are desirable. For coding, a simple version draws the line on both sides:

| Situation | Guidance to give |
|---|---|
| Work that fits in a single response, such as refactoring a function already in view | Do not spawn a subagent |
| Fanning out across items or reading multiple files | Spawn multiple subagents in the same turn |

**You hope the model will also do a related task.**
Write it into the prompt. If you want tests updated along with a renamed method, ask for both.